# Worked example: installing Claude Code on a small Linux VPS

A developer rents a small virtual private server running Linux and starts the Claude Code installer with `curl -fsSL https://claude.ai/install.sh | bash`. The run ends early:

```text
Setting up Claude Code...
bash: line 183: 34803 Killed    "$binary_path" install ${TARGET:+"$TARGET"}
Installation was killed before it could finish (exit code 137). This usually means the system ran out of memory.
Claude Code needs roughly 512MB of free memory to install. Free up memory, then run this script again.
```

The line number and process ID differ between releases and runs. The word `Killed` and the exit code 137 are the useful signals. They usually mean that the Linux out-of-memory (OOM) killer, which terminates processes when the system runs out of free memory, stopped the `claude install` step. Small VPS and cloud instances hit this often. The last line gives the target: about 512MB has to be free for the install.

The developer has three ways forward: add swap space, close other processes, or move to a bigger instance. Nothing else on this server can be stopped, so swap is the choice. Swap uses disk space as overflow memory, which lets the install complete even when physical RAM is low. These four commands create a 2 GB swap file and enable it:

```bash
sudo fallocate -l 2G /swapfile
sudo chmod 600 /swapfile
sudo mkswap /swapfile
sudo swapon /swapfile
```

With swap enabled, the developer retries the same command:

```bash
curl -fsSL https://claude.ai/install.sh | bash
```

One more number matters when sizing the server. The 512MB figure is the free memory needed to install, while Claude Code itself requires at least 4 GB of RAM, so a larger instance is the option to take if one is available.